**Onboarding conversation: following one file reference through the system**

A new engineer joined a team that runs Claude Managed Agents (beta, header `managed-agents-2026-04-01`) with self-hosted sandboxes, one per session, started by a spawn script. She asked her mentor how a CSV file reaches the agent.

"It begins in our Python service," he said, and opened the call that creates sessions:

```python
session = client.beta.sessions.create(
    agent=agent.id,
    environment_id=environment.id,
    metadata={"input_file": "s3://my-bucket/data.csv"},
)
```

She pointed at the last argument. "So that only names a location?"

"Right. `metadata` carries references to whatever we need to stage. Here it's an S3 path, and for source code it could be a commit SHA. If you ever read C# or Go SDK code, the field is spelled `Metadata`."

"And who acts on it?"

"We do. Writing the reference is step one. In step two, the spawn script or `--on-work` handler retrieves the session and reads `metadata`. In step three, it stages the files into the working directory, and that has to happen before any tool runs."

She wanted to create a session from her terminal with cURL to watch it happen. He described how to get an access token for the Claude API: set up Workload Identity Federation using the default `workspace:developer` scope, then exchange the workload's identity token for an access token and put that in `ANTHROPIC_AUTH_TOKEN`.

"Should I add it to my shell profile?"

"No. Set it just in the shell where you run the cURL request. That variable takes precedence over your federation settings."